**Mid-conversation system message as the clock carrier**

A mid-conversation system message is the preferred vehicle for an elapsed-time clock on the Claude API, provided the model in use accepts one. It delivers the time as a new message. For a model that doesn't accept it, the fallback is the in-message form: the clock is written at the end of the newest user message. Every clock sent on an earlier turn stays exactly as it was, neither removed nor refreshed.